**Q: If I paste a 0x hash into Claude Code with the TRES Finance plugin and ask a random question about it, does the transaction story skill kick in? I assumed it would, even without special wording.**

Your assumption matches how the skill is written. `tres-tx-story` is meant to trigger whenever a user pastes a tx hash, meaning a long hex string starting with 0x, and asks anything about it. It is also meant to trigger when a user provides a hash and asks to "analyze", "explain", "visualize", "diagram", "show me what happened in" or "tell the story of" a transaction. Its instructions tell Claude always to use the skill for transaction hash analysis and not to attempt an answer from memory alone.